Before switching a music-licensing research agent to Claude Fable 5.2, its developer reviews a helper that swaps bulky catalog results for one-line notes whenever a track is finished. The helper resembles the prune Anthropic tested on an earlier model, which replaced each search result of over 2,000 characters with a one-line extract at every task boundary.

That helper has to go. Claude Fable 5.2 has preserved thinking, as do Claude Haiku 5.5, Claude Sonnet 5.5 and Claude Opus 5.5. On these models, when an application edits an earlier turn, such as a tool result, the thinking blocks that already follow it become invalid, and the Claude API request can then get a 400 error.

Server-side compaction replaces the helper, since it doesn't count as rewriting a tool result. Turns kept after its summary have their own rules about thinking, and a request can still fail.